Leila, a technical writer, sees a plugin in her terminal that she recognizes from her claude.ai account. She doesn't need it while editing documentation and wonders how to get rid of it.

It's a synced plugin. Claude Code lists plugins synced from a claude.ai account on the **Installed** tab of `/plugin`, in terminal sessions on Claude Code v2.1.273 or later.

Where Leila acts depends on what she wants:

* **To enable or disable it**, she runs `/plugin`, presses **Tab** to reach **Installed**, and changes it there. This works unless her organization marked the plugin as required.
* **To remove it**, she turns the plugin off on claude.ai.

So disabling happens in Claude Code, while removal happens on claude.ai. If her organization requires the plugin, the **Installed** tab won't let her enable or disable it.